**When a gateway's required header breaks MCP OAuth sign-in**

OAuth sign-in fails when requests reach an MCP (Model Context Protocol) server's proxy or gateway without a header it requires, `X-API-Key` for example. Claude Code v2.1.299 or later can sign in through it once the header is configured under the name the proxy reads. The three routes are a `headersHelper` command, the `headers` field, and `--header`; an administrator or plugin author must add the header for servers from managed MCP or a plugin. Configuring an `Authorization` header makes it the server's credential, with no OAuth fallback, so omit it. With the header in place, the shell command is `claude mcp login <name>`.